A plan can double as its own summary when it is built as a collapsible tree. Closed, the tree gives the short version, and the reader expands it level by level to see more detail. This is the structure of a page made by html-plan, a community plugin for producing plans as one HTML page. Its README calls the structure a tree of claims, made of a Title plus levels 1, 2 and 3, each responding to its own question.